Grace, an engineering manager, plans next year's work for a product that relies on the Model Context Protocol (MCP). She worries that a capability her team uses could vanish from the standard with little notice, and she keeps a private spreadsheet of features that seem at risk.

MCP specification revision 2026-07-28 adopted a feature lifecycle and deprecation policy (SEP-2596) that addresses this concern. The policy defined three feature states: Active, Deprecated, and Removed. It set a minimum twelve-month deprecation window, and it established a registry of deprecated features.

Grace can replace her spreadsheet with that registry, which tracks every feature currently in the Deprecated state. Such features remain in the specification but are scheduled for removal, so she can schedule migrations for anything listed. Twelve months is the minimum length of the window, not a fixed removal date.